Next steps, the closing checklist in the sweep report template of the ai-governance-legal policy-monitor skill (anthropics/claude-for-legal), sets different urgency for the two classes of AI policy gap. REQUIRED updates need decisions before the associated use cases go live, or immediately if those use cases are already live. ADVISABLE updates are lower urgency and can be addressed at the next policy refresh.